**Request size is the wrong yardstick for an agent's allowance**

A developer who logs the input size of every call in a Claude agent loop is measuring traffic, not budget spend. The countdown given to a supported model such as `claude-sonnet-5-6` falls as Claude thinks, calls tools, reads tool results and writes text. Those four things are what Claude sees, and they are what gets charged. The setting that behaves this way is the task budget, the `task_budget` object inside `output_config`, a beta feature of the Claude API enabled with `task-budgets-2026-03-13`. It is advisory, and `max_tokens` remains the enforced output limit.